`kms:Encrypt`, `kms:Decrypt` and `kms:DescribeKey` make up the complete list of actions that Anthropic gets in the AWS KMS key policy for Claude customer-managed encryption keys (CMEK). All three go to the IAM role `arn:aws:iam::915198916910:role/anthropic-cmek-client-us`. The wildcard `kms:*` is assigned to the customer's own `arn:aws:iam::<AWS_ACCOUNT_ID>:root`. Use only the role ARN that Anthropic publishes in its documentation, and never one that came by email or chat.